**New here. I have an Anthropic API key and a terminal. What's a curl command to upload a file straight to the Claude API?**

Put your key in the `ANTHROPIC_API_KEY` environment variable, swap in your file's real path, and run this:

```bash
curl https://api.anthropic.com/v1/files \
    -H 'Content-Type: multipart/form-data' \
    -H 'anthropic-version: 2026-10-21' \
    -H "Authorization: Bearer $ANTHROPIC_API_KEY" \
    -F 'file=@/path/to/file'
```

The command calls the Upload File endpoint, `POST /v1/files`, at `api.anthropic.com`. Your key travels as a bearer token in the `Authorization` header, the API version header is `anthropic-version: 2026-10-21`, and `-F` attaches the file as the form part named `file`. This form is for the direct Claude API; uploads on Claude Platform on AWS, Google Cloud (Anthropic managed) and Microsoft Foundry use different URLs and credentials.